**What's this long type with a date in its name?**

*Autocomplete offered me `BetaManagedAgentsAgentToolset20260401Params` and I'm not sure what it holds. Beginner, Rust.*

It is the Rust type for the agent toolset in Claude Managed Agents (beta), the value you later pass to an agent with `.add_tool(...)`. Two methods shape it. `.default_config(...)` accepts a `BetaManagedAgentsAgentToolsetDefaultConfigParams`, which is where the permission policy goes. `.add_config(...)` takes one tool's config, and you chain it again for each further tool:

```rust
let toolset = BetaManagedAgentsAgentToolset20260401Params::new()
    .default_config(
        BetaManagedAgentsAgentToolsetDefaultConfigParams::new()
            .permission_policy(BetaManagedAgentsPermissionPolicy::auto()),
    )
    .add_config(BetaManagedAgentsWebFetchToolConfigParams::new().enabled(false))
    .add_config(BetaManagedAgentsWebSearchToolConfigParams::new().enabled(false));
```

With the `auto` policy shown here, a tool call can pause for your approval.